Amara's analytics team runs Claude Code on Google Cloud's Agent Platform with a model earlier than Sonnet 4.5. Whenever she attaches a database connector mid-conversation, or turns one off, the next answer is slow and costly.

The cause is how MCP tools load. Tool search normally defers them on supported models, but it can be off or unavailable, as on Agent Platform models earlier than Opus 4.5, Sonnet 4.5, and Haiku 4.5. The definitions then load upfront, in the system prompt layer, where a change affects everything cached after it.

In that setup the prompt cache is invalidated when a server connects, when a dynamic tool update adds tools, and when she removes a tool on purpose, such as with a deny rule or by disabling its server in `/mcp`. Settling her servers before a task begins avoids those mid-task re-reads.